**Code review: thinking settings in a two-model Claude API service**

The service under review calls Claude Opus 4.6 for one job and Claude Sonnet 5.6 for a multi-turn agent. Four comments follow.

*1. The Opus 4.6 token budget is inverted.* The submitted settings were:

```
thinking: budget_tokens=10000, max_tokens=1000
```

With extended thinking on Opus 4.6 and earlier, `budget_tokens` has to be smaller than `max_tokens`, so this request errors. Raise the output limit:

```
thinking: budget_tokens=10000, max_tokens=16000
```

*2. The Sonnet 5.6 path sends a beta field without its header.* The agent sets this to get past 400s about thinking blocks "bound to a different conversation":

```
thinking.block_binding.prefix_mismatch_behavior: "drop_block"
```

The setting is a valid alternative to removing blocks by hand, but it belongs to the beta `thinking-binding-controls-2026-08-01`. Because the header is missing, the API rejects the field with a 400 ending `block_binding: Extra inputs are not permitted`. Add the beta value to `anthropic-beta`.

*3. The handler treats all signature errors alike.* It matches only ``Invalid `signature` in `thinking` block`` and then resends with `"drop_block"`. An error with that clause but lacking the "bound to a different conversation" sentence signals a tampered signature, which stays a 400 under any `prefix_mismatch_behavior`. Match on the second sentence before attempting recovery.

*4. The root cause remains.* The agent rebuilds its system prompt with new text on each turn while replaying old thinking blocks. Dropping blocks gets individual requests accepted, but the durable correction is to stop altering the system prompt, tool list and earlier messages mid-conversation.